The tool runner in the Anthropic SDK fails with async tools in two ways. First, it handles a call to the wait tool, which Claude uses when it has nothing to do or say until a result arrives, as a call to an unknown tool and answers with an error such as:

```
Error: Tool 'wait' not found
```

Second, a tool function can't return a running result, the `tool_result` block with `status: "running"` that leaves a call open. An application that uses async tools (Claude Opus 4.8 and newer) writes its own tool loop and calls the Messages API directly.